**Q: I set up Claude in Slack for my last employer. I'd like the same integration at my new job. Do I still look for "Claude in Slack"?**

Look for Claude Tag instead. Claude in Slack switched over to the new Claude Tag experience on August 3, 2026, so Claude Tag is now how you connect Claude and Slack. With it, people tag @Claude into a Slack conversation and Claude takes on the work using the organization's tools.

A company starting fresh sets up Claude Tag directly, while one that was on the earlier Claude in Slack can migrate to it. Check your plan first, because Claude Tag is in beta on Team and Enterprise plans, and only a Primary Owner or Owner can set up its access and channels.